Aiko changed how Anthropic's C# SDK maps a value in its MEAI adapter code, and there are two adapters affected. She would rather not write the same test twice, and she doesn't want to cover one adapter while forgetting the other.

The anthropic-sdk-csharp repository solves this with a shared base class. According to its CLAUDE.md guide, MEAI adapter tests go in `AnthropicClientExtensionsTestsBase`, so that each one runs against both adapters. The classes derived from it hold only flavour-specific cases, meaning behaviour particular to one adapter. Aiko writes her test once in `AnthropicClientExtensionsTestsBase`. If part of her change applies to just one flavour, that case alone goes into the matching derived class.